Work already claimed and only tools left to run: for that situation in self-hosted Claude Managed Agents (beta), give a session ID and a tool list to `client.beta.sessions.events.tool_runner()`, known as `toolRunner()` in TypeScript and `client.Beta.Sessions.Events.NewToolRunner()` in Go. If you want to decide per session what happens, such as starting a sandbox instead of running tools in process, poll with `work.poller()` in Python, `new WorkPoller()` in TypeScript or `environments.NewWorkPoller()` in Go. Most deployments need polling, setup and tool execution handled together, which is the job of `EnvironmentWorker`.